**Setting up a first Cowork project**

*I'm new to Cowork. I already have a folder of client work and a project on claude.ai. Do I have to start with an empty project?*

No. Open **Projects** in the left navigation and choose **+**. Cowork offers three starting points: **Start from scratch** creates an empty project with a new folder, **Import a project** brings an existing claude.ai project into Cowork, and **Use an existing folder** points at a folder you already work from.

Next, give the project a name and a short description, attach the local folders Claude should reach, and write any standing instructions for every session. Whichever start you pick, you can attach more folders, links or projects from Chat (claude.ai) at any time in the project's settings.